**Why iterative Agent Skill development with Claude works**

Iterative development of an Agent Skill (a `SKILL.md` instruction package) with Claude succeeds because three participants each contribute something different. Claude A, the authoring instance, identifies what agents need. The developer provides domain expertise. Claude B, the testing instance with the Skill loaded, reveals gaps through real usage. Each round of refinement therefore rests on observed behavior rather than assumptions.